**Counting channels that set their own model**

To find Slack channels that pick Claude's model themselves, read each one with inherited values through the Claude Tag API and inspect `sources.model`. A channel's own choice looks like this:

```json
"model": {
  "type": "slack_channel",
  "slack_channel_id": "slch_011CZkZmRt4vNq8sHbYw2KdX"
}
```

A value handed down by the workspace has type `slack_workspace` and a `slack_workspace_id` instead. The test works for other settings too: `enabled: false` with a `slack_workspace` origin means that the workspace turned Claude off. This beta API is for Claude Enterprise organizations only.